**Questions and answers on Anthropic credential environment variables**

These answers cover the Anthropic SDK and the `ant` CLI when using Workload Identity Federation (WIF), which exchanges a JWT from your identity provider for a short-lived Anthropic token.

**Should the identity token come from a file or a variable?**
Match what your platform provides. `ANTHROPIC_IDENTITY_TOKEN_FILE` takes a filesystem path such as `/var/run/secrets/anthropic.com/token`, and the SDK rereads it at each exchange, which keeps up with projected tokens that rotate on disk. `ANTHROPIC_IDENTITY_TOKEN` takes the literal JWT and suits platforms that inject the token into the environment.

**Can `ANTHROPIC_SERVICE_ACCOUNT_ID` switch the token to another account?**
No. The federation rule fixes the service account that the token acts as. The variable is optional, and any value you give it has to be the `svac_...` ID of the rule's target account.

**Does `export ANTHROPIC_API_KEY=""` clear the way for federation?**
It may not. An empty variable can still take up its slot in the precedence chain, and both `ANTHROPIC_API_KEY` and `ANTHROPIC_AUTH_TOKEN` override federation. Run `unset` on credential variables that you no longer use.

**Why is `ant` using Google credentials in place of my active profile?**
Look for a `--google-cloud-*` flag or an `ANTHROPIC_GOOGLE_CLOUD_*` variable. These set the project, workspace ID and location for Claude Models on Google Cloud (Anthropic managed). One of them is sufficient to make the CLI authenticate through Google Application Default Credentials. They outrank the active profile, while the federation environment variables outrank them.